**Q: Since side panel sessions run in the cloud now, I can quit Claude Desktop entirely, correct?**

Only for some tasks. The Claude in Chrome side panel reads the tab you're on with no extra setup. Three kinds of task still need the Claude Desktop app open and connected, even though the session runs in the cloud:

- Tasks that need your local files.
- Tasks that need your computer.
- Tasks in which Claude drives Chrome from another surface.

Asking the side panel to summarize the article in your current tab works by itself. If you want Claude to use a file stored on your computer, keep Claude Desktop running and connected.